**Q: We want to add a new organization to our Claude for Government tenant, but nobody has been picked to lead it yet. Can I skip the owner, and if so, who hears about low credit?**

You can skip it. Claude for Government release 2026.11.12.1 made **Primary Owner email** optional in the tenant portal's **Add organization**. Tenant administrators who leave it blank manage the new organization themselves. The same release changed low-credit emails: for an organization with no Owner or Primary Owner, they go to the tenant's administrators. You can recognize those deliveries in the Compliance API, where the `spend_alert.delivered` activity carries `recipient_scope: tenant_admins`.